Emma Teng, Head of AI and Data at the AI-powered recruiting platform Braintrust, explained what set Claude apart when her company evaluated several large language models. Anthropic's case study of Braintrust quotes her as saying, "Claude's ethical AI and safety-first design made it more attractive than other models." Braintrust went on to select Claude.